**The Zoom plugin's PKCE guide on OAuth without PKCE**

The Zoom plugin's PKCE guide, in Anthropic's knowledge-work-plugins repository, labels an OAuth flow without PKCE (Proof Key for Code Exchange) as vulnerable. It traces the attack in four steps. An attacker intercepts the authorization code, exchanges it using the `client_secret`, receives the `access_token` and `refresh_token`, and ends up with full account access. The guide notes separately that a secret embedded in mobile or single-page-app code can be extracted by anyone who decompiles or inspects it.